**Cloud Cowork sessions: when a claude.ai plugin change takes effect**

A Cowork session that runs in the cloud loads synced plugins, meaning the plugins turned on for your claude.ai account, each under the id `<name>@synced`. You may switch one of these plugins on or off for your account while such a session is open. In that case, keep working in the same session. If you still see no difference after a few messages, start a new session.